**DataHub in the Claude Marketplace: Context for Data Agents**

DataHub appears as a plugin in the Claude marketplace on claude.com, under the tagline "Connect AI agents to enterprise data & context." It can be added to Claude, and it is built around DataHub's MCP server, which offers a set of named tools for AI agents to use. The listing states the server's purpose directly: it gives AI agents the enterprise context they need to work with an organization's data. DataHub's listing sums this up by calling the server "the context layer that makes AI agents enterprise-ready."

Two of the capabilities in the listing show what "context" means here. The first concerns curated knowledge. DataHub's MCP server surfaces runbooks, FAQs, business definitions and vocabularies, and the aim given in the listing is that agents operate with the same shared understanding as the organization's own teams.

The second concerns the data assets themselves, and it proceeds in two stages. An agent begins by searching across datasets, dashboards and pipelines. Having found something, it then pulls four kinds of information about it: ownership, governance policies, quality signals and documentation. The listing presents this second stage as the way to understand what one is looking at.

The two capabilities complement each other. Curated knowledge tells an agent how the organization defines and talks about its business, while search followed by retrieval of ownership, policy, quality and documentation details tells the agent about a particular dataset, dashboard or pipeline.